A developer working in Python, TypeScript, Go, Java, Ruby, PHP, or C# has had SDK support since June 18, 2026 for the code execution tool version that programmatic tool calling requires at minimum. The model must also qualify: Claude Sonnet from version 4.5 on, Claude Opus from version 4.5 on, Claude Fable 5, or Claude Mythos 5. The version in question is `code_execution_20260120`.